**`approval.note` in rfq-to-quote**

`approval.note` is where the Claude for Manufacturing `rfq-to-quote` skill records a correction that an estimator makes at Gate 3, the stop where the drafted estimating model is reviewed. The design step always emits its geometry estimate as `draft`. After the correction is recorded, the estimate is re-emitted as `confirmed`, carrying who confirmed it and when.